**Q: Our team talks to Claude in Slack through Claude Tag. One thread is about a really nasty problem, and I'd love for Claude to put more work into it. Can I ask for that in just this one thread?**

You can. In the Claude Code 2.1.352 release (December 17, 2026), Claude Tag gained effort control in Slack. Effort here means how hard Claude works. Mention Claude in the thread and include `!effort` followed by a level, for example:

```
!effort xhigh
```

The level that you give sets how hard Claude works in that thread. `xhigh` is one such level. Remember to include the mention of Claude in the message along with `!effort` and the level.